**Per-change diffs and the closing parts of the report**

A per-change diff contains exactly one latency edit to a Claude API application. Delivering the work this way lets the effect of each edit be told apart from the others, and the diffs are committed only on the user's word. The report that accompanies them ends with three parts in order. "Where the time goes" comes first, then "What was tried", covering the options looked at and what happened with each, and last "What's left, and the next step".